The `/policy-lookup` command in Anthropic's human-resources plugin has a standalone mode that its skill file describes as always working, with no tools connected. In that mode the user can ask any policy question in plain language, or paste the employee handbook into the conversation for Claude to search. The skill promises clear, jargon-free answers in return.